The founder of an appliance-repair helpline is budgeting for next quarter. Each chat begins with the same long parts catalog, stored with prompt caching so that repeat requests read it from the cache. Her forecast for moving from Claude Fable 5 to Claude Fable 5.1 simply copies last quarter's rates.

The base rates can stay. Claude Fable 5.1 and Claude Mythos 5.1 launched on September 1, 2026 at $10 / $50 USD per MTok (million tokens), matching Claude Fable 5, and cache writes were unchanged.

The cache-read line needs correcting. On these two models, prompt cache reads were cut to $0.25 USD per MTok, which is 0.025x the base input price. Reading 40 million cached catalog tokens costs $10 at that rate. Cache read prices vary by model, so the $0.25 figure shouldn't be copied to other models in her forecast.